**Q: Doesn't the keyword skill in Ahrefs Skills - Automations.app just sort keywords by search volume?**

Volume is only one of five dimensions. The skill, ahrefs-keyword-research, finds Ahrefs keyword clusters by intent, country, volume, Traffic Potential and SERP fit, according to the plugin's listing in the Claude marketplace. SERP is short for search engine results page. What it finds are clusters, that is, groups of keywords. If you research terms for a particular market, country is one of the listed factors, next to the searcher's intent. The skill is among the plugin's twelve read-only Agent Skills for Ahrefs SEO research.